Shipping an app, a site or an agent to a global edge network directly from where it was made in Claude is one of the capabilities claimed for Netlify Enterprise. Two starting points are named in its Claude Marketplace listing: Claude Code and Claude artifacts. Each change comes with preview URLs, the listing says, under the heading "Deploy from Claude to production".